**Two token tests for an MCP server**

The MCP server tests for workload authorization grants, the JWTs that a self-hosted Claude Managed Agents deployment trades for access tokens, use two bad tokens. First, send the server a working token with two letters near its end swapped. Then send a valid token that was issued for another audience. The MCP server must answer `401` to each of them.